# Code review: running `claude ultrareview` in a CI job

A teammate's pull request adds this step to run Claude Code's `claude ultrareview` subcommand against PR 1234 in a freshly checked-out folder:

```bash
claude ultrareview 1234 --json > findings.json
```

**Comment 1: this fails before any review starts.** The folder hasn't been trusted through the workspace trust dialog, and sending output to a file means standard output isn't a terminal, so the subcommand has no way to ask about trust. It prints `Error: Workspace not trusted` and exits with code 1. On a developer's own machine, the remedy is to run `claude` in the folder, accept the dialog, and rerun. A CI job uses `--trust-workspace`, which trusts the folder for that single run.

The author's revision:

```bash
claude ultrareview --json --trust-workspace 1234 > findings.json
```

**Comment 2: the argument order is wrong.** `--trust-workspace` accepts no value, and here a PR number follows it. The result is ``Ultrareview did not start: `--trust-workspace` takes no value`` with exit code 1. The PR number or base branch belongs before the flag. Writing `--trust-workspace false` fails in the same way; for a folder you don't trust, omit the flag.

```bash
claude ultrareview 1234 --json --trust-workspace > findings.json
```

**Comment 3: limit which code this runs on.** With the flag present, git and Claude Code can run programs named in the folder's git configuration and project settings. Use it only for code you trust. For a pull request whose code you don't trust, run the review from a branch you trust.

**Comment 4: check the installed version.** Releases before Claude Code v2.1.309 didn't accept `--trust-workspace` on `claude ultrareview`, so the CI environment needs v2.1.309 or later.